Data can leave a sandbox through any host on the allow list, even one limited to reads. Headers, query strings and GET bodies all reach the host's operator under a preset that permits only GET, HEAD and OPTIONS on every path, written `access: read-only`. Hosts that offer WebSockets go further: after a 101 response, NVIDIA OpenShell passes bytes in both directions unchecked, so allow such a host only if that is acceptable to you. Both warnings come from the guidance on writing a ceiling, the signed limit on an agent's network access, in the openshell-policy quickstart of anthropics/claude-quickstarts.